What should a team send when it has confirmed a violation in a Safety Case but no category describes it? The value `other` exists for that situation. Where a category does fit, such as `cyber`, the team names it, up to a maximum of four confirmed categories. A `violation` response to Anthropic needs at least one, and the beta Safety Cases API takes them in the `policy_categories` field.